A marketing analyst worries that a report on a competitor will repeat only what that competitor says about itself. The `/competitive-analysis` command in the research-agent demo of anthropics/claude-agent-sdk-demos spreads the research across several kinds of material. It tells the agent to use multiple researcher subagents, which in this demo are helpers that search the web and save their findings as notes, to cover five areas:

- the company website and official materials
- news and press coverage
- industry analyst reports
- user reviews and feedback
- financial information, if public

Official materials are one area of five, set beside press, analysts and users. Financial information carries a condition: it is covered only when it is public.